Nobody at the plant has set up a timed job yet, and a shift supervisor wonders whether asking for the daily figures by hand would get her a cut-down version.

It would not. In Anthropic's Claude for Manufacturing plugin, saying "morning report" produces exactly the same page as the scheduled run of Chain 3, the morning plant pulse. The plugin's README uses 6:15am as its example of when a person might say it. A schedule supplies only the trigger, which is needed for unattended runs because a plugin cannot wake itself up.

The README calls the manual request a legitimate way to start and claims that it still gives a supervisor ninety minutes back. Later she can automate it with a scheduled task in Cowork or Claude Code's own scheduling, as detailed in `shared/scheduling.md`.